Claude Sonnet 5.5 accepts prompts written for Claude Sonnet 5, and those prompts should perform well without changes. The prompting patterns that applied to Claude Sonnet 5 remain a reasonable starting point when writing for the newer model. One class of task calls for a different model: an Opus model is the better choice for the hardest long-horizon work.